**How to Ground a Claude Support Assistant in a Knowledge Base**

Chatbots, knowledge bases and other tasks that require consistent context call for retrieval, which means grounding Claude's responses in a fixed information set. The steps below follow Anthropic's IT support prompt, where the fixed set is a group of help entries placed in the prompt.

**1. Assign the role.** Begin with a line such as "You're our IT Support AI that draws on knowledge base data. Here are entries from your knowledge base:".

**2. Supply the entries.** Wrap them in one `<kb>` tag. Give every `<entry>` an `<id>`, a `<title>` and a `<content>` element:

```text
<kb>
  <entry>
    <id>1</id>
    <title>Reset Active Directory password</title>
    <content>1. Go to password.ourcompany.com
2. Enter your username
3. Click "Forgot Password"
4. Follow email instructions</content>
  </entry>
</kb>
```

**3. Direct Claude to the entries.** Add the sentence "When helping users, always check the knowledge base first." It points Claude to the supplied material as the basis for its answers.

**4. Fix the reply format.** Ask for a structure that includes a slot for the entry that Claude relied on:

```text
<response>
  <kb_entry>Knowledge base entry used</kb_entry>
  <answer>Your response</answer>
</response>
```

In the sample reply to the IT support prompt, a question about a forgotten email password produced `<kb_entry>1: Reset Active Directory password</kb_entry>`, which is the ID of the entry followed by its title. The `<answer>` element then walked through the four reset steps.